Users of a coding assistant complain that they restate their preferences every morning. The developer has saved those preferences as persistent text documents but needs each new run to see them. In Claude Managed Agents, those documents live in a memory store (public beta), and a session gains access through its `resources[]` array, the same list that holds `file` and `github_repository` resources. In the Python SDK:

```python
session = client.beta.sessions.create(
    agent=agent.id,
    environment_id=environment.id,
    resources=[
        {
            "type": "memory_store",
            "memory_store_id": store.id,
            "access": "read_write",
            "instructions": "User preferences and project context. Check before starting any task.",
        }
    ],
)
```

The store then appears in the session container as a directory. Attaching is a session call, so it uses the `managed-agents-2026-04-01` beta header.